After a merger, a bookstore chain is consolidating cloud accounts and plans to unplug the bucket behind its reading-recommendation assistant, while leaving the workspace's other settings alone.

The workspace runs on Enterprise Frontier Safeguards (EFS), a beta on Claude Platform that provides Zero Data Retention for eligible organizations by writing Sealed Safety Data (encrypted prompts, responses and model reasoning) to storage that the customer owns. Customer-owned storage is a requirement of EFS, so the workspace leaves EFS when it stops using that storage.

If the chain proceeds, the order matters:

1. Stop using the bucket.
2. Delete the bucket's storage destination, if that's possible.
3. If the destination can't be deleted, talk to the Anthropic account team before removing Anthropic's access to the bucket.

Step 3 holds even when everything in the bucket is already past the retention period.